**I'd like to validate our ranges before pasting them into the Claude IP allowlist. What are the rules for a single entry?**

An entry in the IP allowlist (beta) takes one of two forms. It can be one address, or it can be a CIDR range, which is an address followed by a prefix length. IPv4 and IPv6 are both accepted:

```
203.0.113.5       single address
203.0.113.0/24    IPv4 range
2001:db8::/32     IPv6 range
```

Breadth is limited: `/8` is the broadest IPv4 range allowed, and `/32` is the broadest IPv6 range. A smaller prefix number means a wider range, so your validation should reject an IPv4 `/7` or an IPv6 `/31`. Use public addresses, not private ranges.